**Decision guide: which Claude Code control fits the problem**

Claude Code versions 2.1.212 to 2.1.216 added several environment variables, one setting and one command for tuning limits and configuration. Each entry below starts from a situation.

**A session needs a different web search limit.** Version 2.1.212 added a session-wide limit on WebSearch tool calls to stop runaway search loops. The default is 200, and `CLAUDE_CODE_MAX_WEB_SEARCHES_PER_SESSION` tunes it.

**A session needs a different delegation limit.** The same release capped subagent spawns per session to stop runaway delegation loops, also at a default of 200. `CLAUDE_CODE_MAX_SUBAGENTS_PER_SESSION` overrides the cap, and `/clear` resets the subagent budget.

**Slow MCP tool calls move to the background at the wrong time.** Since 2.1.212, calls running longer than 2 minutes are backgrounded automatically to keep the session usable. `CLAUDE_CODE_MCP_AUTO_BACKGROUND_MS` changes the threshold or turns the behavior off.

**Telemetry content is being cut short.** OpenTelemetry content attributes are truncated at 60 KB, and `CLAUDE_CODE_OTEL_CONTENT_MAX_LENGTH`, added in 2.1.214, configures that limit. For correlating messages and tracing tool provenance, that release also added the log event attributes `message.uuid`, `client_request_id` and `tool_source`.

**Filesystem isolation is unwanted but network control should stay.** The `sandbox.filesystem.disabled` setting from 2.1.216 skips filesystem isolation and keeps network egress control.

**Auto mode should return to its defaults.** Version 2.1.212 added a command for this. It asks for confirmation unless `--yes` is passed:

```bash
claude auto-mode reset
claude auto-mode reset --yes
```